What does a minimal compliant Messages API call to Claude Sonnet 5.6 look like in Python, including output handling? It names the model, sets a token limit, sends a user message and picks an effort level. The `thinking` field can be absent.

```python
response = anthropic.Anthropic().messages.create(
    model="claude-sonnet-5-6",
    max_tokens=4096,
    messages=[{"role": "user", "content": "Compare queues and streams"}],
    output_config={"effort": "medium"},
)

print(f"Stop reason: {response.stop_reason}")
for block in response.content:
    if block.type == "text":
        print(block.text)
```

To learn why the response ended, read `response.stop_reason`. To get the text, iterate over `response.content` and check `block.type`.